Gen Sage is a plugin listed in the Claude marketplace, at claude.com/marketplace/plugins/gen-sage. Its listing carries the "Anthropic verified" label. The listing describes the plugin as "Safety for Agents" and says that it provides Agent Detection & Response for AI agents. Agent Detection & Response is abbreviated in the listing as ADR, and the listing's description names AI agents as what that detection and response is for.